A museum's audio-guide team writes exhibit scripts in bulk from a Java tool that calls `client.messages().batches().create(...)`. They now want one job to use a Claude Platform feature that is still in beta, and the developer is hunting for a way to switch it on through the existing call.

The Claude Java SDK has a separate client path for this. A Message Batch, an asynchronous group of Messages API requests, goes through `client.beta().messages().batches()` when it needs a beta feature. The plain `client.messages().batches()` path is the one for ordinary batches.

Moving the job involves three adjustments. The params classes are imported from `com.anthropic.models.beta.messages.batches`. The result types become `BetaMessageBatch` and `BetaMessageBatchIndividualResponse`. The beta itself is named with `.addBeta(...)` on the outer `BatchCreateParams` builder.